**Skipping the opening tool calls of a Claude API agent**

*Question:* Nearly every run of my support agent starts with Claude fetching the customer record and then the recent orders. It feels silly to wait on the model to ask for these. Can I shortcut it?

**Answer:** You can, and the technique is called prefetching. When the first tool calls of a task are predictable, your application runs those tools itself before it makes the first model call, then places the results in the first user turn. Claude begins with the record and the orders already in front of it, so the calls it would have spent requesting them drop out of the loop. The condition is predictability: prefetch what your application already knows the task will need. It changes what the model sees, so check it on your eval.